A QA tester writing acceptance checks needs to know what should happen when someone opens a single bug to edit it and discuss it. For Canopy, the JIRA-like app specified in Anthropic's archived repository anthropics/riv2025-long-horizon-coding-agent-demo, the build plan (`prompts/canopy/BUILD_PLAN.md`) describes an issue detail panel.

The panel is 680px wide and slides in from the right; on smaller screens, a modal overlay is used instead. It contains a large editable summary and a status dropdown. The description field is a markdown editor with a preview toggle, and it auto-saves on blur, meaning when focus leaves the field. An Activity section has three tabs: All, Comments and History. It includes a comment input with markdown support and @ mentions with user autocomplete, so the tester can check that typing @ suggests users.